**I'm new to writing skills. Mine appears in Claude Code's slash menu, but all it shows is the first heading from my file. Did I do something wrong?**

Possibly the frontmatter, the metadata block at the top of a skill or command file, couldn't be read. Before version 2.1.359, Claude Code showed only the file's first heading in that case. Claude Code 2.1.359 (January 5, 2027) changed the `/` menu and `/help` to say outright when a skill's or a command's frontmatter couldn't be read.

Run `claude --version` to see which release you have. On 2.1.359, open the `/` menu or run `/help` and look at your skill's entry. If the notice is there, the frontmatter is what needs fixing.